**Q: I'm new to plugins. If I add the GrowSurf one to Claude, I assume I have to link my GrowSurf account and then say which program I mean. Correct?**

Yes, that is how it works. To use the GrowSurf plugin for Claude, you connect your GrowSurf account and then pick the program you want to work with. The Claude marketplace listing puts it in one sentence: "Connect securely with your GrowSurf account and choose which program to work with." A program here means a GrowSurf referral or affiliate program. If your account holds more than one, the choice tells Claude which of them your requests, such as configuring rewards or reading analytics, are about.